**How do I kick someone out of our organization through the API?**

*We have an offboarding script and I'd like it to drop people from our Anthropic organization too. Is there a call for that?*

There is. The Claude API has an endpoint named Remove User, listed among the beta organization endpoints, and its job is to remove a member from the organization. You send an HTTP `DELETE` request to the path for that person:

```
DELETE /v1/organizations/users/{user_id}
```

Put the member's User ID where `{user_id}` appears and send the request to `https://api.anthropic.com`. When the removal succeeds, the response is HTTP 200 with a small JSON object whose `type` is `"user_deleted"`.